**Some of our Mac users can update Claude Desktop and others can't. What should I check first?**

Look at where the app is installed on each machine. Claude Desktop for macOS can live in either the user's Applications folder (`~/Applications`) or the system Applications folder (`/Applications`), and the location affects who is permitted to update it.

In `~/Applications`, users can update without administrator privileges. In `/Applications`, they need administrator access plus write permissions to `/Applications`, `Claude.app` and all contained files. A user with a system-folder installation who lacks those rights cannot update the app. Keep in mind too that automatic updates don't happen when they have been disabled via enterprise policies.